Typed items or plain text: a Ruby program chooses between them when it consumes a streamed Claude API response. Plain text comes from `stream.text.each`, and items that each carry a `type` come from `stream.each`. Both start from the same Anthropic Ruby SDK call, which uses Server-Sent Events (SSE) and also offers accumulation and SDK-specific events among its helpers. The call is `anthropic.messages.stream`, shown here printing text only:

```ruby
anthropic = Anthropic::Client.new
stream = anthropic.messages.stream(
  max_tokens: 1024,
  messages: [{role: :user, content: "Write a short greeting."}],
  model: Anthropic::Model::CLAUDE_OPUS_5_6
)

stream.text.each { |text| print(text) }
```